Exactly one tab is marked active in a non-empty `tabs` list of a `browser_state` block in the Claude Messages API, and the mark, held in `active`, goes to the tab that is active once the call is done. An empty `title` and `url` are valid, since a blank tab has neither; otherwise the two describe the page on display. The caller assigns each tab's identifier, `tab_id`. Every item in this inventory of open tabs is a `BrowserStateTabEntry`.